**Re-run and Compare in the MCP Inspector**

**Re-run** and **Compare** are two actions in the History panel of the MCP Inspector web client's Tools tab, the panel that keeps up to 20 past calls per tool for the current session. **Re-run** takes the arguments of an earlier run, puts them back into the tool's form and sends the call again. **Compare** works on a pair: tick two runs, choose it, and the Inspector shows a diff covering both their arguments and their results.